The Parameter Fixation Strategy, a reference in the scientific-problem-selection skill of Anthropic's Bio-Research plugin, closes its GLP-1 case study with a key insight. The case concerns a proposed T cell engineered to produce GLP-1 (glucagon-like peptide-1), where a scientist could fix either GLP-1 delivery or the engineered T cell. Which parameter to fix, the skill says, depends on the scientist's own interests and the lab's expertise. Both choices can lead to great projects, but they are different projects.